**The `starting_at` parameter of Get Cost Report**

`starting_at` is the one query parameter of the Claude API's `GET /v1/organizations/cost_report` that is not marked optional. It takes an RFC 3339 timestamp, and the report returns the time buckets that start on or after it. Anthropic's curl example sends no other query parameter, and it passes this one by combining the `-G` flag with `-d`:

```bash
curl -G https://api.anthropic.com/v1/organizations/cost_report \
    -H 'anthropic-version: 2026-10-21' \
    -H "Authorization: Bearer $ANTHROPIC_API_KEY" \
    -d 'starting_at=2024-10-30T23:58:27.427722Z'
```

Get Cost Report is a legacy endpoint; `GET /v1/organizations/analytics/cost` is the choice for new integrations.